**Safety Cases API: 401 on a message read**

A 401 error on a message read (a Safety Cases API request to read a flagged message) means the credential is invalid, expired, or revoked. Get a new credential. On Claude Platform, the credential in question is an access token for flagged messages. If `ANTHROPIC_AUTH_TOKEN` still holds an old token, unset it:

```bash
unset ANTHROPIC_AUTH_TOKEN
```